**Q: We have contracts under German, English and Canadian law. I'm guessing the renewal-tracker skill only knows US holidays when it adjusts deadlines?**

That guess is wrong. When the renewal-tracker skill in Anthropic's claude-for-legal repository (commercial-legal plugin) rolls a cancel-by date back to a business day, the contract's governing law determines which holidays count. For the US that means federal holidays, plus the state's holidays if a state's law governs. England & Wales uses bank holidays, Canada federal plus provincial holidays, and Singapore public holidays. Germany uses Feiertage, which vary by Bundesland, so Claude is told to ask which one applies. If a non-US holiday calendar can't be determined, the skill has Claude flag that US federal holidays are serving as a placeholder and that the date must be verified against the jurisdiction's calendar before anyone relies on it.